**How to set up the Claude latency optimization notebook in Python**

The Claude Cookbook notebook "Latency Optimization on the Claude API" (November 2, 2026) searches for the fastest agent configuration that still reaches an accuracy bar, trying each latency lever against a real eval. If spend is your concern instead, the cost optimization cookbook covers that side of the balance between quality, cost, and latency.

1. Get an Anthropic API key and confirm that you have Python 3.11 or later.

2. Take the `latency_optimization/` folder from the cookbooks repo and start the notebook from inside it. The notebook reads `assets/` (mock data), `results/` (logged runs), and `desk_agent/` (tasks, simulated tools, and graders) by relative path. The file `latency_stats.py` provides statistics, tables, and charts.

3. Create a `.env` file in that directory:

```
ANTHROPIC_API_KEY=your-anthropic-api-key
```

4. Install the dependencies. The `anthropic` package must be version 2.2.0 or later.

```python
%pip install --upgrade "anthropic>=2.2.0" matplotlib numpy python-dotenv
```

5. Define the three models under comparison:

```python
OPUS, SONNET, HAIKU = "claude-opus-5-5", "claude-sonnet-5-5", "claude-haiku-5-5"
MODELS = (OPUS, SONNET, HAIKU)
NAME = {OPUS: "Opus 5.5", SONNET: "Sonnet 5.5", HAIKU: "Haiku 5.5"}
```

The baseline is Opus 5.5 at its default effort level, medium. It was chosen because it gets most of the notebook's tasks right, and speeding up a configuration that cannot do the work would be pointless. The remaining levers then concentrate on bringing that baseline's latency down.